**A sign-in address isn't always a reachable one**

An app planning to send notifications to whatever address arrives with a sign-in with Claude (in beta) should first look at the domain. Some accounts carry an Apple relay address, and messages sent there might not get through. Requesting a separate contact address from the person covers this case. Relay addresses are on `private.icloud.com` or `privaterelay.appleid.com`, and they show up in the ID token's `email` claim.